A property listings site wants Claude to draft a blurb for each new home, all submitted together from a Rust job. The developer planned to write the listing number into every prompt and hope it came back in the answer.

The Message Batches API, which takes many requests as one batch, already has a label for each entry. In the Claude API Rust SDK, `BatchCreateRequest` wraps an entry's `BatchCreateRequestParams` with a `custom_id`, and the result lines carry that ID back. The collection goes to `create`, which returns the batch.

```rust
let requests = [("listing-1", "Describe a garden flat"), ("listing-2", "Describe a loft")].map(|(id, prompt)| {
    let params = BatchCreateRequestParams::builder()
        .model("claude-opus-5-6")
        .messages([MessageParam::user(prompt)])
        .max_tokens(16000)
        .build();
    BatchCreateRequest::builder().custom_id(id).params(params).build()
});
let batches = client.messages().batches();
let mut batch = batches.create(requests).await?;
```

With the listing number as `custom_id`, the prompt can stay about the home itself.